# Code review: a `skills/list` entry for Claude

An MCP server that gives Claude skills through the MCP Skills extension describes each skill in one `skills/list` entry with a `uri`, a `frontmatter` object and a `resources` array. This draft has defects:

```json
{
  "uri": "skill://pdf/SKILL.md",
  "frontmatter": { "name": "PDF_forms", "description": "Fill PDF forms" },
  "resources": []
}
```

**`uri`: correct.** It is the address of `SKILL.md`. Claude compares it as an exact string, so keep the spelling identical everywhere.

**`frontmatter.name`: change it.** A name has 1 to 64 characters, limited to lowercase letters, digits and single inner hyphens, and it must match the last folder in `uri`. Here that folder is `pdf`. When renaming, avoid `anthropic-skills`: it is reserved, and one skill with that name can make Claude hide all of the server's skills.

**`resources`: fill it in.** List every file in the skill's folder once, `SKILL.md` included. Each item needs a `digest` (`sha256:` followed by 64 lowercase hex digits) and a `size` in bytes. Don't send `"dynamic"`. Claude uses a loaded skill's file only if the entry listed it and the bytes match.

**`frontmatter` as a whole: mirror the file.** Its fields and values must equal those in `SKILL.md`, so fix the name there too. If the file gains `allowed-tools`, `hooks` or `model`, copy them into the entry even though Claude ignores them.

The corrected entry, for a folder that holds only an 89-byte `SKILL.md`:

```json
{
  "uri": "skill://pdf/SKILL.md",
  "frontmatter": { "name": "pdf", "description": "Fill PDF forms" },
  "resources": [
    {
      "uri": "skill://pdf/SKILL.md",
      "digest": "sha256:ee6024f82b2b67a88a67e49b6a8e90d82ce5084f5e5df5cb26c7a3c6d392b3ae",
      "size": 89
    }
  ]
}
```